**About every 60 days: the recurring copy task for added MCP tunnel hosts**

Roughly every 60 days, a setup-issued server certificate for a Claude Enterprise MCP tunnel is renewed, but only on the Docker Compose host that was set up first. The hosts added later don't renew it, so copying the new certificate to each of them is your job from the moment they join. An expired copy causes failed requests. To catch one in time, set an alert on each host's certificate expiry date.